**The runner's non-root user**

The user that runs a Claude Code self-hosted runner behind the self-hosted Agent Proxy (public beta) must be non-root, with no capabilities, no way to gain privileges, no `sudo` rights and no extra groups. It needs a home folder and a `--base-dir` it can write. The example runner image runs as root, so add a user to it. On a Linux VM, create the user and base folder:

```bash
sudo useradd --create-home --user-group --shell /usr/sbin/nologin claude
sudo install -d -o claude -g claude /workspace
```

With Docker, start the container with `--cap-drop ALL --security-opt no-new-privileges`.